# The Delegation-Diligence Loop in AI Fluency for K-12 Educators

Claude Academy's course AI Fluency for K-12 Educators has a lesson on ethics and responsible AI use. It sets three goals: teachers learn to apply Delegation and Diligence to decisions about student data, they identify the ethical concerns that matter most to them, and they draft personal ethical commitments for their use of AI.

The first goal rests on the Delegation-Diligence loop, which the course calls the outer loop because it frames every AI interaction. One half of the loop takes place before the educator hands anything off, and the other half takes place after the AI returns its output.

**Delegation** is the upfront half. The educator decides what is worth giving to AI at all, which means choosing the right task, the right tool and the right data, and also naming what stays in the educator's own hands. A teacher who sorts her data work into parts that are safe to hand to AI and parts that she must keep is practicing Delegation.

**Diligence** is the half that follows. The educator verifies, attributes and owns the final product. In practice she checks the output against what she already knows, is transparent about the role that AI played, and stands behind the result.

Student information places a firm limit on the choice of tool. Data protections like FERPA apply to AI tools, so the course tells educators to use only district-approved tools for anything that involves student information.

The lesson's 10-minute video shows the loop through Ms. Okafor, a 7th grade science teacher who uses AI to work with data and improve her instruction.